**Selecting one server from an MCP Inspector file**

How you narrow a catalog or config file to a single entry depends on the MCP (Model Context Protocol) Inspector client. The TUI has you pick interactively, and the web client shows all servers in the file. Selection by name on the command line works in the CLI alone, through `--server <name>`. Giving that flag to the web client yields a note and no filtering, while giving it to the TUI yields an unknown-option error.